A plain sentence can handle a plugin installation in Claude Code: "Install the claude-api plugin from the anthropics/skills plugin marketplace". Developers who prefer to type the steps themselves run `/plugin marketplace add anthropics/skills` first and `/plugin install claude-api@anthropic-agent-skills` second. Note that the two commands use different names, `anthropics/skills` in one and `anthropic-agent-skills` in the other. Both routes install the `claude-api` skill, which gives Claude reference material for building on the Claude API.